Depth of data and speed of action point to different Anthropic features. An organization whose AI security server screens governed prompts through inference hooks can deny them in real time, before inference. If that Claude Enterprise organization also wants an organization's settings or a full non-text file, it needs the feature that returns richer data after the fact. That feature is the Compliance API, served under `/v1/compliance/*`.